**Does `RegisterKey` create the KMS key for me?**

*I assumed `RegisterKey` on Claude Platform on AWS provisions a key and `DisableKey` tears it down. But my cleanup job's `DisableKey` call was rejected. Have I misread these?*

Yes. The encryption key IAM actions work on customer-managed encryption key (CMEK) registrations, meaning your organization's record of which AWS KMS key ARNs are registered. None of them creates, modifies, or disables a key inside AWS KMS. `RegisterKey` records a key, and `DisableKey` (`DELETE /v1/organizations/external_keys/{id}`) takes the registration away while leaving the KMS key untouched.

As for the rejection, check your workspaces. `DisableKey` is refused for as long as any workspace is still using that key.